To find running or failed statements in the Amazon Redshift Data API, a caller has to ask for them explicitly, since a listing request with no status filter brings back finished statements only. Anthropic's claude-tag-plugins redshift-api reference names seven filter values: `SUBMITTED`, `PICKED`, `STARTED`, `FINISHED`, `FAILED`, `ABORTED` and `ALL`. Results can be narrowed further by a case-sensitive prefix in `StatementName`. Page size is set by `MaxResults` (0–100), with `NextToken` carrying on to the next page. These fields belong to the `ListStatements` action.

```json
{"Status": "ALL", "MaxResults": 100}
```